**Five terms for building Linked billing**

Claude Platform's Linked billing lets an operator (the company that runs a product) bill Claude API requests to a customer's own Claude organization. It is a beta on the Claude API, so endpoints, parameters and behavior can change.

**Connection.** The link that a customer's approval of your OAuth app creates between their Claude organization and one of your user profiles. An organization can be linked by a single profile only.

**Customer profile.** The profile that holds the connection. If your product keeps a profile per person and several of those people work for the same customer, they can't each link. Anthropic recommends adding one profile that stands for the customer's organization and linking it. Its ID goes on every request that the customer pays for.

**`metadata.user_id`.** The field that tells Anthropic which person sent a request when the profile ID names the whole organization. The value has to be an opaque ID. A name, an email address or a phone number never belongs there.

**`access_type`.** A setting sent when the profile is created. Omitting it, as Anthropic's samples do, produces an `application` profile. An organization that resells API access sends `"access_type": "passthrough"` when creating the customer's profile.

**Approving again.** What happens when you send a customer to approve for a profile that is already connected. The code exchange, where your back end trades the approval code for the connection ID and OAuth tokens, then ends in one of three ways: it hands back the existing connection ID with a new access token, it returns `invalid_grant`, or it replaces the connection with a new one. The scopes that the connection holds and the scopes in the new approval together determine which.